**Q: To highlight whoever is talking in the Zoom Video SDK for Web, I assume I have to compare everyone's volume myself and pick the loudest?**

That comparison is already done for you. The `active-speaker` event delivers an array sorted by volume with the loudest participant first, so the first entry is the one to highlight. The event-handling guide in the Zoom plugin for Claude checks `payload.length > 0` before reading that entry, then passes its `userId` to the app's highlighting function:

```javascript
client.on('active-speaker', (payload) => {
  // Array sorted by volume (loudest first)
  if (payload.length > 0) {
    const activeSpeaker = payload[0];
    highlightActiveSpeaker(activeSpeaker.userId);
  }
});
```